**Reviewing a diff or pull request in Claude Code**

A review of the current diff or of a pull request runs through one Claude Code command, which takes an effort level and a PR number as `/code-review <level> <pr#>`. As of version 2.1.223 (August 6, 2026), leaving the level out meant the most recently typed level was used again, and entering `/code-review high` switched it. A deep cloud review uses `/code-review ultra`. That version also turned `/review` into another name for `/code-review`.